**Chat transcript: rescuing a test link**

Two engineers are testing Linked billing, the beta Claude Platform OAuth feature that charges Claude API usage to a customer's own Claude organization. Ines has the Admin role.

**Tomas:** The test user approved, but exchanging the one-time code for a connection returned `unauthorized_client`. Should I restart the approval?

**Ines:** Not yet. Did we set a default workspace?

**Tomas:** I skipped it. We won't use customers' access tokens.

**Ines:** A new app needs one regardless, and the exchange fails this way without it. That refusal doesn't spend the code. It's good for 5 minutes, so resend it if time remains after I fix this.

**Tomas:** Where is the setting? I never saw it.

**Ines:** On the app's **Client authentication** tab in the Claude Console. It appears only after an **Operator service account** has been selected and saved, meaning the account our back end calls the API as. Ours is saved now, so **Default workspace for platform auth mode OAuth tokens** shows below it. That's the `connection_token_workspace_id` setting.

**Tomas:** Use our analytics workspace.

**Ines:** It doesn't qualify. The workspace has to be unarchived and have the operator as a member, and our operator isn't a member of that one. I clicked **Choose workspace** and took the built-in **Default**, which includes every service account. Saved.

**Tomas:** The code is one minute old.

**Ines:** Send the same one. A saved change can take a few minutes to reach `auth.claude.com`, so watch the 5-minute limit.